An IT director at a logistics company has been told that moving her systems to Amazon Web Services will take months, and she is looking for a consultancy that can shorten the schedule. One firm that works on this problem is Caylent, a North American cloud consultancy and AWS Premier Tier Services Partner. It helps more than 1,200 customers build and run their systems on AWS.

Caylent built Caylent Accelerate™ for this kind of job. Accelerate is an agentic delivery system, meaning that AI agents carry out stages of the work, and it runs hundreds of Claude instances in parallel. According to Anthropic's case study of Caylent, Accelerate finishes migrations in days instead of months. Caylent built it because manual effort had priced modernization out of reach: one database migration can cost more than 10,000 engineering hours before a single workload is validated.